Priya runs a two-person translation business on Claude's Free plan. She pastes the same style instructions into every new conversation and wonders whether a reusable version means paying for an upgrade. It doesn't. Skills, which give Claude specialized knowledge and workflows, are available on the Free, Pro, Max, Ultra, Team, and Enterprise plans. The condition is that code execution must be enabled, so Priya should turn that on before she tries to use a skill.

Her business partner, who builds their internal tools, asks whether skills also work outside the Claude apps. They do, with a caveat: skills are available in beta for Claude Code users, and in beta for all API users who use the code execution tool.